**Timeline: Delivery Hero's Path to the Herogen Agent**

These dates come from the Claude customer case study on Delivery Hero, the delivery group that built an autonomous software delivery agent named Herogen.

**Around 2021.** Delivery Hero began centralizing. Its local brands, many of them formerly independent startups, had long made technical decisions almost entirely on their own, which left each team with its own build systems, infrastructure and preferences. Rodrigue Schäfer, Vice President of Platform, said that winning everyone over to the idea of a global developer platform took around a year and a half.

**Mid-2024.** An experimentation phase started, in which different teams piloted different AI tools. The results were promising, but the decentralized approach made consistent measurement and large-scale adoption difficult.

**Late 2025.** A new generation of models arrived. Until then, many engineers in the platform organization had remained skeptical about agentic engineering.

**Q4 2025.** The Herogen team shipped an MVP (minimum viable product) with a single merged pull request, a pull request being a proposed code change submitted for review. The team was a virtual one, made up of a principal engineer and two staff engineers, and Schäfer funded it from within his own organization. Herogen is built on Claude Opus 4.5 as its primary coding model.

**Q1 2026.** The goal for the quarter was 100 merged pull requests. According to Schäfer, the team met it before Herogen went GA (generally available) in February. It then set a goal of 500 and met it, doubled that to 1,000 and met that too. "We ended the quarter at 18 times the original goal," he said.